**Q: We keep our documents in iManage. My assumption is that connecting Claude means exporting the lot and maintaining a second copy somewhere. Is that how the iManage Work Connector for MCP works?**

No, not according to its listing in the Claude marketplace. The iManage Work listing says the connector keeps documents in iManage without bulk exports or replication, so neither a mass export nor a second copy of the content is part of the design it describes. The same listing makes a related claim about integration work: the iManage Work Connector for MCP replaces custom integrations with one open protocol, MCP.